Tracing why a `managed` member of a Claude Enterprise organization can do something means following a short chain. Start with the groups the member belongs to, then look at the custom roles attached to each group, since those roles supply the member's permissions. The Admin API calls this arrangement role-based access control and shortens it to `rbac`, which explains endpoint names like `rbac_groups` and scope names like `write:rbac_groups`.